**Our dashboard turns every null into zero. A colleague says that's wrong for Cowork's `file_edit_count`. Isn't null just "no edits"?**

Your colleague is right. In the response of the Claude Enterprise List User Activity endpoint (`GET /v1/organizations/analytics/users`, called with a `read:analytics` API key), `cowork_metrics.file_edit_count` is null, and never 0, while the file-edit metrics are not enabled for the organization. A null therefore tells you nothing about how many edits happened. When the metrics are enabled, the field holds the number of successful file-edit tool calls in Cowork sessions, covering four tools together: Edit, MultiEdit, Write and NotebookEdit. Keep null separate from zero in your dashboard.